# Troubleshooting Claude Tag Bundle Attachments

A Bundle is a named set of access that Claude uses in the Slack channels or workspaces where it is attached. These entries cover common obstacles when managing Bundles with the Claude Tag API.

**The organization can't use the API.** The Claude Tag API is open to Claude Enterprise organizations only. It is a beta feature whose header is `experimental-claude-tag-2026-10-21`.

**The key can list Bundles but can't attach them.** Check the scopes of the Enterprise Admin API key in `ANTHROPIC_API_KEY`. The `read:claude_tag` scope covers reading, while changes such as attaching require `write:claude_tag`.

**A channel has no ID in the API.** IDs exist only for channels and workspaces that are set up for Claude Tag. Attaching a Bundle never performs that setup, so the channel has to be set up first.

**The channel ID was copied from Slack.** The `slack_channel_id` field takes the API's own `slch_` ID, not Slack's. In Python, a correct request looks like this:

```python
client = anthropic.Anthropic()

target = client.beta.organization.claude_tag.bundles.targets.create(
    "capp_011CZkZjLP1cWxj5EtMmdgbq",
    target={
        "type": "slack_channel",
        "slack_channel_id": "slch_011CZkZmRt4vNq8sHbYw2KdX",
    },
)
```

**A cleanup script needs to delete a Bundle.** The API can't do this. Organization owners and Claude Tag admins can delete a Bundle only in claude.ai, where they can also create Bundles.